**Q: I'm the Claude admin for our org. Can I push a plugin out so people just have it, or does everyone need to opt in?**

Either is possible. As an admin distributing a plugin (a group of files that teaches Claude a specific job, such as your monthly close process), you have two choices. You can make the plugin available for people to install, which leaves the install step to them, or you can have it installed by default.

Organization-distributed plugins usually come from a private marketplace that the admin manages. That is separate from the plugins individuals add for themselves in Claude on the web or Claude Desktop, which are saved to each person's own account.